**One engineer uses Claude in our Slack channels far more than anyone else. How do I put a spending cap on just him?**

You can't. Claude Tag spend limits apply at the organization level and the channel level, and there's no way to cap what a single member spends in channels. The closest control is a limit on the channels he works in.

His one-to-one DMs are handled differently. If he has connected a Claude account, that DM usage bills to his own seat and follows the seat's usual limits. A DM from a member who hasn't connected an account can bill to your organization, and work in a group DM bills to your organization.